**Money going out and money coming in**

An online tutoring marketplace has asked its backend developer, Idris, to build two Airwallex features: sending money to tutors and giving parents a link to pay. He would like to know which tools relate to each feature when he works on them with Claude.

The Airwallex Developer connector, a Model Context Protocol (MCP) server in the Claude marketplace, lists tools for both areas among its 12. Three of them concern transfers: `create_transfer`, `list_transfers` and `simulate_transfer_result`. Two concern payment links: `create_payment_link` and `list_payment_links`.

Both groups contain a tool whose name starts with `create_` and one that starts with `list_`, while only the transfer group has a `simulate_` tool. Idris can map the tutor feature to the transfer tools and the parent feature to the payment link tools. He gets started with his Airwallex sandbox credentials.